# `deploymentOrganizationUuid`

`deploymentOrganizationUuid` is a setting for Claude Desktop on third-party (3P) that administrators fill in so that Anthropic support can locate the issues their organization reports. It matters because essential telemetry, meaning the crash reports, error stack traces, and performance timings that the app sends to Anthropic, is tagged with an organization ID. Set `deploymentOrganizationUuid` in your deployment so that support can find your reports.